**How to fetch one Claude Tag Slack workspace with curl**

These steps call Get Slack Workspace, a beta endpoint of the Claude API that returns a single Slack workspace connected to Claude Tag.

1. Put the workspace's identifier in the shell variable `ID`. The `id` path parameter is a string that starts with `slws_`.
2. Put your key in `ANTHROPIC_API_KEY`. The call below sends it as a bearer token in the `Authorization` header.
3. Run the request:

```bash
curl https://api.anthropic.com/v1/organizations/claude_tag/slack_workspaces/$ID \
    -H 'anthropic-version: 2026-10-21' \
    -H 'anthropic-beta: experimental-claude-tag-2026-10-21' \
    -H "Authorization: Bearer $ANTHROPIC_API_KEY"
```

Two of these headers, `anthropic-version` and `anthropic-beta`, are optional for this endpoint. The call above sends `2026-10-21` as the version and `experimental-claude-tag-2026-10-21` as the beta value.

4. Read the JSON body of the 200 response. The example response for this endpoint has seven top-level fields:

- `id`, the workspace's identifier
- `created_at` and `updated_at`, timestamps such as `"2019-12-27T18:11:19.117Z"`
- `settings`, the workspace's settings
- `slack`, an object that contains `workspace_id`
- `sources`, which names the settings level behind each value
- `type`, with the value `"slack_workspace"`

The body has both a top-level `id` and a nested `slack.workspace_id`. The value that belongs in the URL path is the workspace identifier with the `slws_` prefix.

This call leaves out the `include_inherited` query parameter, so `settings` shows what the workspace itself stores.